Kenji works on the risk desk of a digital asset exchange. In a single afternoon he has doubts about a new customer, a corporate account, a wallet address and one unusually large transfer, and he wonders whether one tool can look at all four. The Didit plugin in the Claude marketplace names exactly these subjects. According to its listing, the Didit MCP server screens people, companies, wallets and transactions for AML (anti-money laundering) and fraud risk. The server gives Claude access to Didit's identity and fraud tools over natural language, so Kenji can ask Claude for the screening in plain words. The listing presents screening alongside two other capabilities, verifying individual identities and verifying businesses.